Lena has just used Claude to build role descriptions, an onboarding guide, templates and a tracker for her reading program. Now the board wants two new positions, evidence that the program works and more applicants.

She can continue the same conversation with follow-up prompts, and Claude Academy suggests three. One adds role descriptions for new positions, such as Curriculum Developer and Family Engagement Coordinator, with the instruction "Use the same detailed format as the existing roles." Another asks Claude for a program evaluation system: quarterly volunteer satisfaction surveys, an annual program impact assessment, a retention metrics tracker and an improvement planning template, with specific questions and analysis frameworks. The third requests recruitment materials: a one-page overview flyer, social media post templates with different angles, a volunteer interest form and talking points for recruitment presentations.